A software vendor's support desk tools sit behind a Claude Enterprise MCP tunnel with three installs, one of them an idle standby. The team asks when it is safe to retire a certificate authority (CA).

Two conditions must both hold. No CA replacement may be under way, though one that halted at the limit of two CAs doesn't count. And each install must pass a tool call test on the CA that stays.

The standby is an exception to testing. An install that serves no requests, or whose CA is revoked or expired, needs no test. Its CA still remains on the list of CAs in use that the Owner compares against **Certificates**.

Research preview tunnels follow these rules only on release 3.0.0 or later.